**Q: The Stack Overflow plugin for Claude is just one search tool, right?**

No, it has three. The Stack Overflow plugin's listing in the Claude marketplace names these tools:

- `so_search`
- `get_content`
- `answers`

`so_search` is only the first entry in that list, and `get_content` and `answers` come with the same plugin. The listing gives the three names under its "Tools" heading and describes the plugin as a whole by saying that it enables AI tools and agents to access trusted developer knowledge from Stack Overflow. When you refer to the tools, note the spelling: `so_search` and `get_content` each have an underscore, while `answers` is a single lowercase word.